**I rewound a few messages in Claude Code and then want to switch renderers. Will the dropped messages come back?**

They won't. When `/tui fullscreen` relaunches Claude Code into fullscreen rendering (a research preview), it carries over the conversation as it appears on your screen, not the longer transcript stored on disk. If you used `/rewind` earlier in the session, the relaunched session picks up from the point you rewound to. Say you rewound past your last three messages: the new session opens without those three. In the extreme case where you rewound to before your very first message, the relaunch gives you an empty conversation.